To have the Claude API work on a request for 25 minutes instead of the default hour, an application places this integer field at the top level of the request body:

```json
"server_timeout_minutes": 25
```

Accepted values run from 15 through 60, so the setting can reduce the 60-minute server timeout but not extend it. The request also needs the header `resumption-2026-10-08`, which belongs to the beta feature Resumable Messages.